Priya runs operations for a small furniture importer and wants Claude to work with the tools her team already uses. Browsing a list of add-ons, she can't tell which ones anyone has checked and which ones are simply there.

The place to look is Claude's Connectors Directory. It lists connectors from Anthropic and from third-party developers, and every entry shows how much review Anthropic has given it. Three labels describe a connector's status. Verified means Anthropic tested its tools for quality and compatibility, and a checkmark appears beside the name. Community means a third-party developer built it and Anthropic screened it without an in-depth review. Custom means the user added it personally and Anthropic hasn't reviewed it. Priya should read the label on each connector before she connects it.